**Q: I've used Claude Managed Agents for a while and thought every agent in a workflow run had to be registered up front. Still true? I'm on the Java SDK.**

Listing agents ahead of time is only one of two options. In Claude Managed Agents (beta), a workflow is a program that an agent writes to run many agents, and each agent in a run can be either of these kinds:

- An **inline agent**, defined by the workflow program itself.
- A **predefined agent**, which you add to the `predefined_agents` list of the `workflows` setting in the agent's `multiagent` block.

In Java the list is spelled `predefinedAgents`, and PHP uses that spelling too. C# and Go call it `PredefinedAgents`, inside `Workflows`. Use the list for agents that you want to supply yourself.